Sofia administers developer laptops for a small agency. One engineer built a color scheme for Claude Code and asked her where it lives on disk, and what the odd value recorded as his preference means.

Every custom Claude Code theme is a JSON file stored in `~/.claude/themes/`. The theme's identifier, called its slug, is the filename with the `.json` extension removed. A file at `~/.claude/themes/dracula.json` has the slug `dracula`.

When someone selects a custom theme in `/theme`, Claude Code saves `custom:<slug>` as the theme preference. For that example file, the stored value is `custom:dracula`. The slug can differ from the label on screen: the file's optional `name` field sets the display label in `/theme`, and the label defaults to the slug when `name` is absent.